A freshly created matter does not become the active one on its own in Anthropic's claude-for-legal product-legal plugin. Claude is instructed to ask the user whether they want to run `/product-legal:matter-workspace switch <slug>`. By that point the matter's folder holds a `matter.md` written from the template after intake, a `history.md` containing one "Opened" entry and a `notes.md` with nothing in it yet. These are the closing steps of the `new` subcommand in the `matter-workspace` skill.